Dana, a finance analyst, has finished writing a folder of instructions and reference files that teaches Claude her team's reporting workflow. A colleague wants to use it, and she is unsure how to hand the folder over.

The skill-creator guide, kept as `references/skill-creator-original.md` in the skill-development skill of the plugin-dev plugin in the `anthropics/claude-plugins-official` repository, covers this in Step 5 of its skill creation process, titled "Packaging a Skill". A skill is a modular package made of a required SKILL.md file and optional bundled scripts, references and assets. According to the guide, once the skill is ready it should be packaged into a distributable zip file, and that zip file is what gets shared with the user. Packaging also validates the skill first, so Dana learns whether it meets all requirements before her colleague receives it.